**Q: Which Claude Code setting makes it check with me before changing or running anything?**

Use the Manual permission mode. Permission modes in Claude Code control what Claude can do without pausing for approval, and Manual lets just one category through unprompted: reads. Claude can look at your files without interrupting you, but every other action, such as editing a file, waits for your approval first.

So Manual doesn't prompt for literally everything, since reading is exempt, but nothing beyond reading happens until you say yes. You can reach it by pressing shift-tab, which cycles through the everyday modes, and the status bar at the bottom shows when Manual is active.